Conditional Access device and token-protection policies in Microsoft Entra ID can be satisfied when Claude Desktop on third-party (3P) signs users in through the OS broker. That broker is Company Portal on macOS and Web Account Manager on Windows, and the flow is unavailable on Linux. The identity provider has to be Entra ID, the app's Entra ID registration needs the required redirect URIs, and the `issuer` attribute of `inferenceIdpOidc` has to be `https://login.microsoftonline.com/{tenant-id}/v2.0`. An administrator selects this flow by giving `inferenceIdpAuthFlow`, available since version 2.7032.0, the value `broker`.